Wrench Board, Alexis Chapellier's electronics repair tool from the Built with Opus 4.7 hackathon, takes three inputs from the user: a schematic, a boardview (the view of the board and its components) and a description of the symptoms. Its agent creates a unified electrical graph and reasons over it. The agent then points to the exact pad to probe, reads measurements and updates its hypotheses, continuing until it diagnoses the issue.